Finding GitHub issues that likely duplicate a given issue, with a cap of 3 results, is the job of one command file kept in the anthropics/claude-code repository. Claude receives an issue and is asked to identify up to three others that probably duplicate it. The file that gives this instruction is the dedupe command, stored at `.claude/commands/dedupe.md` and described as "Find duplicate GitHub issues".